**Is it right that an AI agent is the number one contributor to the ClickHouse repo?**

That overstates what was reported. Anthropic's "The Claude Code guide for startups" (August 20, 2026) says two purpose-built agents were then the #2 and #3 contributors to the ClickHouse repo. They were designed to fix flaky tests and find missing test coverage. ClickHouse co-founder and CTO Alexey Milovidov reported that the database company had turned nearly every stage of its software development lifecycle (SDLC) into an autonomous loop. Operations are handled by a separate family of agents, and the ClickHouse team uses Claude Code to build those agents and iterate on them.